**Zoom Meeting SDK Component View size constraints**

Component View in the Zoom Meeting SDK has size limits for each view type, according to the HD Video Resolution guide in the partner-built Zoom plugin (Anthropic's knowledge-work-plugins repository). Speaker view runs from a minimum of 240 × 135 to a maximum of 1440 × 810 at 16:9. Gallery view runs from 720 × 411 to 1440 × 720, also listed at 16:9. Ribbon view runs from 240 × 135 to 316 × 720 and has a variable aspect ratio.